# Three Ways to Host Claude Managed Agents, Compared

Anthropic describes Claude Managed Agents as "a suite of composable APIs for building and deploying autonomous agents." To get long-running agents into production, it provides a harness that calls Claude, sandboxes for the agent's code, credential handling, and session history. The three hosting options differ in who runs those parts.

| Option | Who hosts what | When it arrived |
|---|---|---|
| Hosted service | Anthropic runs the infrastructure on the Claude Platform | First, at launch |
| Self-hosted sandboxes | The customer hosts just the sandbox | Second, for teams whose code had to stay in their own environment |
| Self-hosted service | The customer hosts the whole service | Third, in private beta in November 2026 |

**What is shared.** Anthropic's four security principles apply to all three options: the brain (harness) and the hands (sandbox) are split, credentials stay out of the sandbox, network access can be limited, and every session leaves a full record. Developers on the self-hosted service also build with the same core APIs as developers on the hosted service.

**Where practice differs.** Network limits show how one principle is carried out differently depending on the host. Each environment can be confined to a list of allowed hosts, with requests anywhere else blocked. Anthropic's example is an agent that fixes broken builds, whose list might contain just a git host and a package registry. A customer that hosts the sandbox itself configures the same limits in its own firewall.